# Comparing `/code-review` follow-up across Claude Code environments

The `/code-review` command finds correctness bugs in a branch's changes. How you read, track and undo its work depends on where and how the review runs.

**Reading the findings.**

| Environment | How Claude reports |
| :- | :- |
| Terminal session, where the review is a forked subagent | Text in the reply |
| `-p` run with text or JSON output | Text in the reply |
| Host application that requests the findings list, such as the desktop app | The `ReportFindings` tool, whatever the effort level |

**Tracking the fixes.** The findings list delivered through `ReportFindings` gets updated. Suppose a review in the desktop app reports three findings and you later ask Claude, in the same session, to fix them. Claude reports the findings again, and Claude Code labels each entry in the updated list as fixed, skipped, or no change needed.

**Undoing the fixes.** For `/code-review --fix`, which asks Claude to apply the findings to your working tree, the deciding factor is background versus foreground:

* A **background** review writes its edits outside the session's checkpoints. Running `/rewind` afterward recovers only those files that Claude had edited earlier in your conversation. Changes the review made to any other file remain, and git is the tool for reverting them.
* A **foreground** review makes its edits during your own turn, so `/rewind` undoes them in the ordinary way.

In a terminal session the review runs in the background as a subagent, so plan on using git there for files that Claude had not already edited.